Suppose one team wants its Claude access governed by AWS IAM and billed through AWS, and also wants full Anthropic API parity. A second team is building on the Bedrock ecosystem and needs to stay inside it. The second team should use Amazon Bedrock. The first team should use Claude Platform on AWS, the Anthropic-operated service, keeping in mind that its parity has some per-feature exceptions. Both services coexist, so each team can take the option that fits.